`getServerToServerToken()` stands for the new way of obtaining a Zoom API token in the JWT migration example of the partner-built Zoom plugin's authentication guide (anthropics/knowledge-work-plugins). It is awaited to fetch a Server-to-Server OAuth token, and it takes the place of the deprecated pattern, in which the application signed its own token with `jwt.sign(payload, apiSecret)`.

```javascript
// OLD (JWT - Deprecated)
const token = jwt.sign(payload, apiSecret);

// NEW (Server-to-Server OAuth)
const token = await getServerToServerToken();
```